**Choosing how to deliver Claude's Slack settings**

How your team already works decides the tool for managing Claude's settings in Slack. A team with its own pipeline should call the Claude Tag API (beta, Claude Enterprise only) and sync the settings from version control. Seeing a plan before anything changes in Slack, or holding these settings next to configuration that Terraform already manages, points the other way, to the Claude Tag resources in Anthropic's Terraform provider.